**400: web_fetch tool use found without a corresponding result block**

*Why am I blamed for a missing `web_fetch_tool_result`? Anthropic runs that tool, not me.*

```text
`web_fetch` tool use with id `srvtoolu_01HxbWnMRmbWyMfUtJKC45rA` was found without a corresponding `web_fetch_tool_result` block
```

Check whether your follow-up user message has anything after its `tool_result` blocks. When Claude directly calls a server tool such as `web_fetch` together with one of your client tools, the Claude API postpones the server call until your results arrive. A trailing block, such as text, signals that the assistant turn has ended. The fetch is then left unresolved, and the request fails with this 400 `invalid_request_error`. Remove the extra block and send only the `tool_result` blocks, so the API can run the fetch itself.